Nadia manages a sales operations team and has carefully tuned the settings of a buyer interview study. Before letting an assistant touch it, she wants to know whether it only reads results or can alter things too.

The Perspective AI connector, which gives Claude control of AI-moderated customer interview studies, does let Claude make changes. Its Claude marketplace listing spells them out under "What Claude can change." Claude can create invite links for participants. It can send results to Slack, HubSpot, Gmail or a webhook through automations that the user sets up. It can overwrite a study's settings, and it can permanently delete automations. The last two bear most on Nadia's concern: a request to Claude can replace the settings she tuned, and deletion of an automation is permanent.